**The token-counting endpoint as a preserved-thinking check**

On Claude models with preserved thinking, such as Claude Fable 5.1, each `thinking` block carries a `signature` that records the `system` prompt, the `tools` and the messages that came before it. When the block is sent back, the API checks that this history is unchanged. The request field `thinking.block_binding.prefix_mismatch_behavior` selects what happens on a mismatch: `error` rejects the request, and `drop_block` removes the block.

This check is not confined to `/v1/messages`. The token-counting endpoint, `/v1/messages/count_tokens`, applies it to replayed thinking blocks too:

| Mode | Result from `/v1/messages/count_tokens` when a block fails |
|---|---|
| `error` | The same 400, with the diagnosis header (`anthropic-thinking-prefix-mismatch`, unpublished and subject to change) when that header is present |
| `drop_block` | A 200, with the dropped block excluded from the count |

Three consequences follow. First, an application that counts tokens ahead of every request sees the 400 at the counting call, before it ever reaches `/v1/messages`.

Second, the endpoint is the cheapest way to look for breaks. Counting is free and no output is sampled, so a set of captured conversations can be replayed against it in `error` mode, and each 400 marks a break. That pass belongs before any paid `/v1/messages` replay.

Third, the answer has a limit. `input_transformations` is the response array that lists dropped thinking blocks one entry at a time, and the counting endpoint does not return it. A counting pass therefore shows whether something is broken and where, but it cannot say how many blocks were dropped. That number requires a `/v1/messages` replay.